**URL elicitation: required params?**

Three of them. In the Model Context Protocol (MCP) specification version 2026-07-28, a URL mode elicitation request, which sends the user to an external page instead of showing a form, must include:

- `mode`, set to `"url"`.
- `message`, a human-readable string explaining why the interaction is needed.
- `url`, a string holding the URL the user should navigate to. It must contain a valid URL.

```json
{
  "method": "elicitation/create",
  "params": {
    "mode": "url",
    "url": "https://mcp.example.com/ui/set_api_key",
    "message": "Please provide your API key to continue."
  }
}
```

Don't leave out `mode`. Only form mode requests may omit it, and clients must treat a request without `mode` as form mode.